**Our proxy authenticates with Kerberos, and another office uses NTLM. Can I just put my login in the proxy URL for Claude Code like people do elsewhere?**

Credentials in the URL are the method for proxies that use basic authentication, as in:

```bash
export HTTPS_PROXY=http://username:password@proxy.example.com:8080
```

Kerberos and NTLM count as advanced authentication, and Claude Code's suggested route for them is different. Consider using an LLM gateway service, and pick one that supports the authentication method your network requires. In your case that means checking for Kerberos support for your own office and NTLM support for the other one. The same suggestion holds for other advanced proxy authentication methods.